# How to replace a setup-created MCP tunnel CA on Helm (Claude Enterprise)

These steps apply to a Claude Enterprise MCP tunnel installed with Helm and no supplied certificate. The setup component reuses a stored certificate authority (CA), so you delete the CA and then rerun setup. Delete nothing until the tunnel has room for a new CA.

In `values.yaml`, confirm that `tunnel.domain` is set, that `certificates` holds only `setupTokenSecret` naming the `tunnel-setup` Secret, and that `setup.skip` isn't `true`. If your install has another name, substitute it for `mcp-tunnel` throughout.

**1.** Print and record the old CA fingerprint.

**2.** Ask an Owner to create a token under **Setup tokens**, then paste it at the prompt:

```bash
kubectl -n mcp-tunnel delete secret tunnel-setup --ignore-not-found
(
  printf 'Setup token: '; read -rs TOKEN; echo
  [ -n "$TOKEN" ] && printf %s "$TOKEN" |
    kubectl -n mcp-tunnel create secret generic tunnel-setup \
      --from-file=setup-token=/dev/stdin
)
```

Expect `secret/tunnel-setup created`.

**3.** Delete the stored CA. This is irreversible, and the server certificate can't be renewed until setup passes, so go straight to step 4.

```bash
kubectl -n mcp-tunnel patch secret mcp-tunnel \
  -p '{"data":{"ca.crt":null,"ca.key":null,"ca-pending.crt":null,"ca-pending.key":null}}'
```

**4.** Run setup by upgrading at your recorded chart version and digest, editing nothing further:

```bash
helm upgrade mcp-tunnel \
  oci://us-docker.pkg.dev/anthropic-public-registry/charts/tunnel:<chart-version>@<chart-digest> \
  -n mcp-tunnel \
  -f values.yaml &&
  kubectl -n mcp-tunnel rollout status deployment/mcp-tunnel &&
  kubectl -n mcp-tunnel get pods -l app.kubernetes.io/component=gateway
```

**5.** Check that the stored CA signed the stored server certificate. The first command overwrites any `ca.crt` in the current directory.

```bash
kubectl -n mcp-tunnel get secret mcp-tunnel -o jsonpath='{.data.ca\.crt}' | base64 -d > ca.crt
kubectl -n mcp-tunnel get secret mcp-tunnel -o jsonpath='{.data.tls\.crt}' | base64 -d |
  openssl verify -no-CApath -no-CAstore -CAfile ca.crt &&
  kubectl -n mcp-tunnel rollout restart deployment/mcp-tunnel &&
  kubectl -n mcp-tunnel rollout status deployment/mcp-tunnel
```

Proceed only on `OK`, and revoke nothing otherwise. Next, confirm that the fingerprint changed, wait until no old pod remains, and test the tunnel with a tool call before an Owner revokes the old CA.